# Decision guide: workspace, single channel, or channel rule in Claude Tag

A Claude Tag bundle grants Claude access in the Slack places it is attached to. Below the **Slack** scope, which covers every connected workspace, admins have three options at `claude.ai/admin-settings/claude-tag`.

**Every channel in one workspace needs the access.** Attach to the workspace, which must already be paired. Use **Add > Bundle** under **Claude's access** on the workspace's page on the **Channels** tab. Alternatively, turn on its switch under **Where it applies** on the bundle's page and select **Save changes**; all paired workspaces are listed there while the bundle is off for **Slack**.

**One channel needs more than the workspace baseline.** Attach to the channel. If Claude was added to it, the channel is already on the **Channels** tab beneath its workspace, shown by an admin-given page name, its Slack name, or its raw ID. Open the page and choose **Add > Bundle**.

**Similarly named channels need the same access.** Create a channel rule, which attaches a bundle by name pattern. With `inc-*` and an incident-response bundle, Claude joins each new public incident channel with that access. Only an Owner of the Claude organization can edit patterns or add and remove their bundles. A rule for all workspaces, or one on the **Slack** page, reaches matches in every connected workspace, whereas a single-workspace rule stays within that workspace. It also covers matching channels Claude was invited to before the rule existed. Channels matching a blocked pattern remain off-limits, except in some Enterprise Grid setups.

**The bundle holds elevated credentials.** Choose a private channel. On a public channel, the bundle's access goes to whoever joins, and most Slack workspaces let anyone join, so the join policy ends up as the effective access control.